# Worked Example: From an EBITDA Multiple to a Valuation Range

The figures below are the illustrative ones in the valuation-methodologies reference of the initiating-coverage skill, part of the equity-research plugin in Anthropic's anthropics/financial-services repository.

**Step 1: the implied control premium.** The target's EBITDA (earnings before interest, taxes, depreciation and amortization) over the last twelve months (LTM) is $450M. Two multiples of enterprise value (EV) to EBITDA are applied: 13.0x from precedent transactions (past acquisitions of similar companies) and 11.0x from trading comps (similar public companies).

```
Implied EV (Precedent) = $450M × 13.0x = $5,850M
Implied EV (Trading) = $450M × 11.0x = $4,950M

Implied Control Premium = $5,850M / $4,950M - 1 = 18%
```

A gap in this direction is normal: according to the reference, precedent multiples typically sit above trading multiples because a control premium is built into them.

**Step 2: the valuation bridge.** Discounted cash flow (DCF) analysis joins the other two methods in one table. Each price per share is multiplied by its weight, and the products are added.

| Method | Enterprise Value | Equity Value | Price/Share | Weight | Implied Value |
|---|---|---|---|---|---|
| DCF Analysis | $5,200M | $4,200M | $42.00 | 50% | $21.00 |
| Trading Comps | $5,500M | $4,500M | $45.00 | 30% | $13.50 |
| Precedent Trans. | $5,850M | $4,850M | $48.50 | 20% | $9.70 |

The sum, $21.00 + $13.50 + $9.70, is a weighted-average price of $44.20.

**Step 3: the range.** The reference says always to present a range, not a point estimate. The base case is the most likely scenario, the bull case uses optimistic revenue growth and margins, and the bear case uses conservative assumptions.

```
Bear Case: $38 - $40
Base Case: $42 - $46
Bull Case: $48 - $52
```